**Pairing session: why is the inventory missing the text?**

Two developers are writing a Python SDK script against a Claude Managed Agents memory store, a set of small text files that agents keep across sessions (public beta, header `agent-memory-2026-07-22`, which the SDK sets on these calls). `client` is their SDK client and `store` is the store object.

*Ines:* Here is my inventory loop.

```python
for m in client.beta.memory_stores.memories.list(store.id, path_prefix="/"):
    if m.type == "memory":
        print(f"{m.path}  ({m.content_size_bytes} bytes, sha={m.content_sha256[:8]})")
    else:  # "memory_prefix"
        print(f"{m.path}/")
```

*Tomas:* What is the `else` for?

*Ines:* A hierarchical listing mixes two kinds of entry. `Memory` entries are the documents. `MemoryPrefix` entries behave like directories and hold a `path` with nothing else, so asking one for its size would make no sense. I branch on `type` before touching memory fields.

*Tomas:* You print sizes and hashes without passing `view`. I tried adding the text itself and it wasn't there.

*Ines:* The list default is `view="basic"`, which is metadata only. Size and hash count as metadata. The text arrives when you pass `view="full"`, which puts `content` on each item.

*Tomas:* I want just one memory, and I have its `mem_...` ID in `memory_id`.

*Ines:* Then skip the list.

```python
mem = client.beta.memory_stores.memories.retrieve(memory_id, memory_store_id=store.id)
print(mem.content)
```

*Tomas:* No `view="full"` here?

*Ines:* `retrieve` already defaults to it, so `mem.content` is filled in. The `view` argument matters mainly on the list endpoints.